**Q: What can I actually set inside `model` on `anthropic_beta_bedrock_agent`?**

Two attributes are yours to set. In this resource of the Anthropic Terraform provider, which manages a Managed Agents agent on Amazon Bedrock, the `model` block requires `id` and has one optional attribute, `effort`, which sets how hard Claude works on each inference call. The `id` is the inference profile ID of the model:

```terraform
model = { id = "us.anthropic.claude-sonnet-5-5" }
```

The block's other two attributes, `inference_geo` and `speed`, are read-only. Amazon Bedrock refuses three other forms of identifier with a 400 error: a Claude model name such as `claude-sonnet-5-5`, an ID with no geography prefix such as `anthropic.claude-sonnet-5-5`, and an inference profile ARN.